**Q: Partway through a chat, my app switches Claude to a different structured outputs format for the final summary. Does the prompt cache survive that? What else should I watch?**

It doesn't survive: changing the structured outputs format invalidates the cache for that conversation. Other changes on the Claude API that invalidate the prompt cache include:

- editing the system prompt
- editing a tool definition
- changing `effort`
- changing the thinking configuration
- changing the `speed` setting

The affected part of the prefix is then written again instead of read. For instructions and effort, there are forms that keep the cache on models that support them: mid-conversation system messages and per-message effort (beta). On models that run the prefix check, editing the system prompt or `tools` can also return a 400 error.